Batches, threads, compaction, and Managed Agents share a trait on Claude Platform: a refused request can show up in each of them. A team using any of these features needs to know what form the refusal takes there. Claude Platform covers that under Refusal responses, a topic that also defines which fields a Claude API refusal has and at what point it arrives.